# How to prepare a cutover from Amazon Bedrock to Claude Platform on AWS

Claude Platform on AWS gives an AWS account access to the Claude API on a stack that Anthropic operates. These steps cover account, billing and data preparation before production traffic leaves Amazon Bedrock.

1. **Arrange pricing.** Ask your Anthropic account representative to help set up commercial terms for Claude Platform on AWS. A negotiated discount or AWS Marketplace private offer on one platform is not automatically valid on the other.

2. **Brief the finance team.** Invoices will continue to come from AWS, and AWS commitment retirement stays as it was. The channel changes, though: billing runs through AWS Marketplace instead of appearing as a native AWS service.

3. **Turn on outbound web identity federation.** Do this once in every AWS account that is new to the platform. Bedrock does not need the step, but on Claude Platform on AWS skipping it makes all requests fail with a federation error.

4. **Keep SigV4 if it suits you.** AWS IAM with SigV4 signing remains a supported authentication method. Sign with the service name `aws-external-anthropic`.

5. **Note the change of data processor.** On Bedrock, AWS processes the data, Anthropic retains no inference inputs or outputs, and Anthropic's Zero Data Retention (ZDR) program does not apply. After migration, Anthropic is an independent data processor. The retention requirement for Covered Models, a group that includes Claude Opus 5.6, holds on either platform.

6. **Verify ZDR where a workload depends on retention guarantees.** ZDR must be requested through your Anthropic account representative, under the same policy as the first-party Claude API. Before such a workload moves, confirm that your organization has it enabled and that it covers the models you use.